**When not to run the tool calls in a Claude response**

Tool calls that appear in a response are not always meant to be executed. Under the Claude API's Resumable Messages beta, a response lacking an `available` token has two stop reasons that rule execution out. One leaves the tool calls unrun, and it shows up as `stop_reason` `refusal`. The other, an uncommon case, means throwing away the whole response in addition to skipping its tool calls; its value is `schema_enforcement_failed`.